**Briefing: Workload Authorization Grant reaches beta**

On December 8, 2026, Anthropic's changelog on claude.com announced that Workload Authorization Grant, abbreviated WAG, had become available in beta. The release covered two products at different stages. Claude Tag received WAG as a public beta. Claude Managed Agents received it as a private beta, for which access has to be requested.

WAG is an open standard built on OAuth. It concerns the credential that an agent presents when it reaches into an organization's own systems. Where agents might otherwise share one API key, WAG lets each agent in Claude Tag hold a credential of its own, and that credential is short-lived.

Anthropic named two results of this arrangement. The first is tracing: since every agent has a separate credential, an organization can follow each agent across its systems. The second is selective cutoff: a single agent can be cut off without the organization having to replace a shared key.

The announcement was illustrated with a decoded Claude Tag identity token in which the line giving the agent ID was highlighted. The changelog summarized the feature in one sentence: "Give each agent in Claude Tag its own short-lived credential for your systems, in place of a shared API key."